A hotel chain's concierge service hands refused Claude requests to a shared pool of retry workers, and those workers hold a mix of credentials. Some retries work, while others fail with one of three messages:

```text
fallback_credit_token: does not belong to this workspace
fallback_credit_token: does not belong to this organization
fallback_credit_token: was issued on a different platform
```

All three come from fallback credit, the Claude Platform beta (`fallback-credit-2026-07-01`) that lets a refused request be retried on another model without paying twice to cache the conversation. The credit token in a refusal is tied to where that refusal happened. A retry from another workspace, organization or platform gets a 400 `invalid_request_error`.

Record the origin with each token and route the retry back there. On Amazon Bedrock and Claude Models on Google Cloud (Google managed), no workspaces exist, and the token is bound to the caller identity.